A retail company that accepts payments through Pine Labs is deciding whether one Claude plugin could serve several departments. The owner watches sales, the finance and operations staff follow payouts, and an engineer maintains the checkout. The operations head asks who the plugin is actually intended for.

Pine Labs Payments Assistant is built for three groups: merchants, finance and operations teams, and developers integrating Pine Labs. Its features line up with those groups. It connects Claude to a Pine Labs merchant account for plain-language questions about orders, transactions, settlements, subscriptions and success rates, which serves the owner and the finance and operations staff. For the engineer, it generates Pine Labs checkout integration code and pulls the right API reference. All three roles at the company fall within its stated audience.